At a software consultancy, one client runs everything on AWS and another on Google Cloud. Mei, the architect for both accounts, needs her developers to learn to use Claude through the cloud each client already has.

Claude Academy provides one course per provider. For the Google Cloud team, "Claude on Google Cloud" (66 lessons, 9 quizzes, 8.5 hours) covers working with Anthropic models through Google Cloud's Agent Platform, including setup, prompting and production deployment patterns. For the AWS team, "Claude with Amazon Bedrock" (65 lessons, 8 quizzes, 8 hours) covers integrating and deploying Claude through Amazon Bedrock, including API implementation and production-ready applications on AWS. Both courses include tool use, RAG (retrieval-augmented generation) and agents. Mei can assign each developer the course that matches the client's cloud from the list at academy.claude.com/all.